**What `github_create_issue` and `slack_send_message` have in common**

`github_create_issue`, `slack_send_message` and `asana_list_tasks` each begin with the service they belong to, describe an action, and are written in snake_case. That is the pattern to follow when naming a Model Context Protocol tool. Beyond its name, a tool should have a display name in `title`, along with `description` and `annotations`; `inputSchema` is added whenever the tool accepts arguments. These conventions come from the guide to v2 of the MCP TypeScript SDK in the mcp-builder skill, part of the anthropics/skills repository.